In a Telegram group with many members, only some of them may be meant to trigger the Claude Code bot. The Telegram plugin supports this with a list of permitted senders kept in each group's entry in `access.json`, and the `--allow` flag restricts members when adding a group:

```
/telegram:access group add -1001654782309 --allow 412587349,628194073
```

Leaving the list as `[]` opens triggering to every member, although `requireMention: true` still means they must mention or reply to the bot. The list is the group entry's own `allowFrom` array.